**Retry after installing a missing language server binary**

Claude Code retries a code intelligence plugin's language server after you install a binary that was missing: it tries again the next time Claude edits a matching file, meaning a file with one of the plugin's extensions. One exception applies. If you installed the binary into a directory that isn't on the `PATH` of the shell you started `claude` from, start a new session from a shell where it is.